If you resell Claude API access, or run a platform or gateway on it, you can let Anthropic aim a safety enforcement action at a single end customer rather than at your entire organization. That becomes possible when Anthropic knows which customer each request belongs to. The mechanism is user profiles, available since October 20, 2026, at `/v1/user_profiles` and through both the SDK and the `ant` CLI.